S2S OAuth and Chatbot are the two Zoom OAuth flows that come without a refresh token, according to the oauth skill of the partner-built Zoom plugin in Anthropic's knowledge-work-plugins repository. Each issues an access token that lasts 1 hour. Since there is nothing to refresh with, the skill's strategy for both is to request a new token before expiration, and it says not to try to "refresh".